**`VERTEX_REGION_CLAUDE_5_6_OPUS` and `VERTEX_REGION_CLAUDE_FABLE_5_2`**

`VERTEX_REGION_CLAUDE_5_6_OPUS` sets the region in which Claude Code runs Opus 5.6 on Google Cloud's Agent Platform, and `VERTEX_REGION_CLAUDE_FABLE_5_2` does the same for Fable 5.2. They matter for fast mode, the faster, higher-cost configuration, because on Agent Platform it works only in the global region or the US or EU multi-region. Export them in the shell before Claude Code starts:

```bash
export VERTEX_REGION_CLAUDE_5_6_OPUS=global
export VERTEX_REGION_CLAUDE_FABLE_5_2=global
```